JSON-RPC batching had a short life in the Model Context Protocol (MCP) specification. It was added in revision `2025-03-26` and removed in revision `2025-06-18`, a single release later, with no deprecation period. SEP-2596, the feature lifecycle and deprecation policy created on 2026-04-17, listed this among the ad hoc retirements that motivated a formal process.